**Q: Classification eval for a Claude-powered app, with positives and negatives labeled. Which numbers go in the report?**

Five numbers, each reported as a separate metric:

1. **Precision on the positives:** of the cases the app called positive, the share that really were.
2. **Recall on the positives:** of the truly positive cases, the share the app caught.
3. **Specificity on the negatives:** of the truly negative cases, the share the app correctly called negative.
4. **False-positive rate:** the share of truly negative cases that the app wrongly called positive.
5. **Overall accuracy:** the share of all cases labeled correctly.

The first four come from the confusion matrix, the table of true labels against predicted ones. They go alongside accuracy and should not be folded into it.